To detect changes that leave existing users worse off, CI for the Anthropic Terraform provider runs identical configurations and state through two providers, one from the base branch and one from the pull request's head. Terraform validates, plans and plans a destroy under each, and any worse treatment by the head fails the run. Reviewers still file a finding for a break that this automation ought to detect, as the repository's REVIEW.md instructs. The check is the `breaking-changes` job, whose code lives in `tools/tfcompat`.